A risk detection check in self-hosted Claude Managed Agents sends session history to your inference provider. For every session that the check reviews, the session's content is transmitted so that Claude can examine it for risky behavior. That content includes any credential that appears in a tool result within the session.